**We use `DefaultAioHttpClient()` with the Anthropic Python SDK. A teammate insists it depends on the separate `httpx-aiohttp` package and wants to keep that pin through the 1.x upgrade. Who's right?**

On `anthropic` 1.x the separate package is no longer needed for that. The aiohttp transport now ships inside the SDK itself, and the `aiohttp` extra (`anthropic[aiohttp]`) installs only `aiohttp`. The extra's name is the same as in 0.x, and `anthropic.DefaultAioHttpClient` is unchanged.

Before deleting the line, check why it is there. If `httpx-aiohttp` was pinned only so that `DefaultAioHttpClient()` works, remove it. Searching the project for `httpx-aiohttp` and `httpx_aiohttp` shows whether anything else relies on it.